**Q: On Google Cloud (Anthropic managed), where do my project and workspace go when I delete a skill version? I kept looking for a header.**

Both go in the URL. The Delete Skill Version request on Google Cloud (Anthropic managed) is sent to `claude.googleapis.com`, with the project, the `global` location and the workspace placed ahead of `/invoke/v1/skills/...`. Authentication uses a bearer token printed by gcloud:

```bash
curl https://claude.googleapis.com/v1/projects/$ANTHROPIC_GOOGLE_CLOUD_PROJECT/locations/global/workspaces/$ANTHROPIC_GOOGLE_CLOUD_WORKSPACE_ID/invoke/v1/skills/$SKILL_ID/versions/$VERSION \
    -X DELETE \
    -H 'anthropic-version: 2026-10-21' \
    -H "Authorization: Bearer $(gcloud auth application-default print-access-token)"
```

Fill in `ANTHROPIC_GOOGLE_CLOUD_PROJECT` and `ANTHROPIC_GOOGLE_CLOUD_WORKSPACE_ID` for your setup, plus `SKILL_ID` and `VERSION` for the version being deleted. The command `gcloud auth application-default print-access-token` supplies the access token inline.